The result of validating a zipped plugin marketplace exists only in the response: it cannot be fetched again later, and no entry appears on the Compliance API activity feed. That result covers the well-formedness of `marketplace.json`, the plugins that synchronization into claude.ai would skip along with the reasons, and the plugins carrying warnings. It arrives as a `PluginMarketplaceValidationReport`, with `type` fixed at `plugin_marketplace_validation_report`, from the Plugins API's Validate Plugin Marketplace Archive endpoint. Only Claude Enterprise organizations without HIPAA readiness enabled have access.